**Our team ships packages through a registry that the MCP Registry doesn't support yet. Is the list fixed for good, or can we help get ours added?**

The list isn't fixed. The MCP Registry, the official metadata repository for public MCP (Model Context Protocol) servers and currently in preview, points to packages hosted on package registries, and more package registries may be supported in the future based on community demand. Support for any particular one is a possibility, not a promise.

If you're interested in building support for a package registry yourselves, open an issue on the GitHub repository at https://github.com/modelcontextprotocol/registry. The MCP Registry's Package Types guide shows which package types and registries are supported today.